**Headers for managed connectors**

Managed connector headers, which admins set in Claude Desktop on third-party (3P), have gone only to each connector's own address since December 4, according to Anthropic's December 12, 2026 changelog. Connectors let Claude work in other apps, and 3P means Claude runs through a provider the organization chooses. If a connector's sign-in page sits at a different address and needs those headers, the admin should move the page to the connector's address or exempt it at the gateway.